A greeting from a shell profile, such as `Shell ready on arm64`, can show up in front of the JSON that a Claude Code hook prints. This may be surprising, because the shells that run hooks are non-interactive. The profile gets loaded anyway in certain setups, and anything it prints arrives on stdout first. The setups to look for are Git Bash and configurations like the `BASH_ENV` variable pointing at `~/.bashrc`.